**Two plugins errored on the same day, and my teammate says to rescan both** *One content scan shows `scan_did_not_finish`, the other `scan_invalid_archive`. We publish both with the Claude Plugins API. He figures an error is an error. Is he right?*

He's right about only one of them. `scan_did_not_finish` means the scan did not finish or its result is no longer available, and the remedy is to get a new scan.

The plugin with `scan_invalid_archive` needs different treatment. The scan refused or could not process that version's archive, so it never checked what the files say, and running it again does not help. Fix the archive by changing the files, then store a new version.

If the new scan of the first plugin's unchanged files ends `errored` with the same `reason`, stop uploading those files and contact support.